**Q: I'm new to Claude Code and saw something called rust-analyzer-lsp in Anthropic's plugin repo. What is it for?**

The rust-analyzer-lsp plugin is a Rust language server for Claude Code, and its job is to provide code intelligence and analysis for Rust code. A language server is a program that analyzes source code in a given language and supplies the results to another tool, which here is Claude Code. The plugin lives in the `plugins` folder of Anthropic's GitHub repository anthropics/claude-plugins-official, at `plugins/rust-analyzer-lsp`. That repository's README describes the `plugins` folder as holding internal plugins developed and maintained by Anthropic, while third-party plugins added before submissions moved to claude.ai/directory/manage sit in the separate `external_plugins` folder.